Two hundred dollars a month in Claude Platform credit is the amount that comes with Claude's Ultra plan, while $100 a month is the amount attached to the Max plan. A subscriber estimating how much Claude API work the subscription will fund each month should use the figure for their own plan. These allowances are known as monthly API credits.